A café owner planning a second location needs a business plan for the coming years and a cash flow plan to go with it. She expects her assumptions to change, so a one-time document full of fixed numbers would go stale quickly. She wants an AI agent to build the plan and keep it as a working model.

Layerz: Financial Models is a plugin listed in the Claude marketplace at claude.com/marketplace/plugins/layerz that addresses this kind of need. Its listing says the agent builds budgets, forecasts, business plans and cash flow plans and keeps them as live financial models. Each model is made of items, formulas, dependencies and scenarios. For the café owner, that means her business plan and cash flow plan would exist as structured models the agent maintains, with formulas and dependencies linking the items and scenarios for the different cases she wants to consider.